Retention in Anthropic's Compliance API follows two rules that do not affect each other. The Activity Feed event log retains 6 years of organization activity, and new events are queryable within 1 minute of occurring. Chat, file, and project content follows the retention rules configured for the organization, which are indefinite by default, unless a user deletes the content sooner.